**Which ID goes in the URL when updating a Claude API user profile?**

*Path wants `user_profile_id`. Is that my own customer ID? Also, which headers?*

It's the ID of the user profile itself, a string of the form `uprof_...`, such as `uprof_011CZkZCu8hGbp5mYRQgUmz9`. That value is the `id` field of the profile object. Put it in the path of the beta Update User Profile endpoint, `POST /v1/user_profiles/{user_profile_id}`.

The endpoint lists three optional headers. `anthropic-version` takes a string, `anthropic-beta` takes an array of beta values, and `anthropic-workspace-id` takes a string. One body parameter does depend on a beta header: sending `policy_attestations` needs `platform-efs-attestation-2026-11-05`, and only platforms that Anthropic has approved for this can send that parameter.